A new associate is handed a meeting brief on a client's private funds and wants to know how to read the main table.

Step 3 of the `alts-brief` skill, in Anthropic's Claude for Financial Advisors plugin, builds a position table with one row per position and nine columns:

```
| Fund | Manager/Strategy | Commitment | Called-to-Date | NAV | Unfunded | Recent Activity | Lockup/Liquidity | As-of Date |
```

Recent Activity holds two kinds of entry. First come the fund's capital calls and distributions from the lookback window. After them comes any upcoming call for that fund, marked upcoming with its amount and due date. The placement matters because the flags in Step 4 cite these rows, and a call mentioned only elsewhere would leave the cash flag with no row to point at.